**Q: I'm setting up our team in a Claude Console organization for the first time. What roles can I give people, and who can create API keys?**

A Claude Console organization has five organization roles, and every one of them includes the Playground:

| Role | What it allows |
| --- | --- |
| `user` | Playground |
| `claude_code_user` | Playground and Claude Code |
| `developer` | Playground and managing API keys |
| `billing` | Playground and managing billing |
| `admin` | Everything listed above, plus managing users |

People who need to manage API keys should get `developer` or `admin`. Someone in finance fits `billing`, and only `admin` can manage users. This list holds for Console organizations only, because Claude Enterprise organizations use another set of roles.